**Q: We call the Claude API from Ruby over raw HTTP, with no Anthropic SDK involved. Can the API spans still join our OpenTelemetry traces?**

Yes. Without the SDK, you pass the connection along yourself by injecting the active span's trace context into the request headers. Trace context is the information that identifies the trace and span your code is currently in. In Ruby, the call is:

```ruby
OpenTelemetry::Trace::Propagation::TraceContext.text_map_propagator.inject(headers)
```

Here `headers` stands for the headers of your outgoing Claude API request. Run the line while the span you want to connect to is active, then send the request with those headers. The same technique applies if you use some other client in place of raw HTTP.